The organiser of a monthly meetup for artists who code is choosing talks to recommend in her newsletter. For each one she adds a line about any award connected with it, and she wants the wording right for a talk on a staffless music business in Estonia.

That talk is the Code with Claude session "I built an entire music tech company with Claude". Its description cites a hackathon prize in these words: "Hackathon Creative Exploration prize." The line follows the description's account of a zero-employee company shipping a macOS gesture-to-MIDI app, Eurorack modules, a remote synthesiser platform and a collaborative music machine, with Claude used across C++, Swift, Elixir, PCB design and go-to-market work.

In her newsletter she can write that the session description cites a hackathon Creative Exploration prize, which keeps the prize's name exact and shows whose claim it is.